Financial firms want to control which documents go into an analysis and how each step of it is constructed. For that reason the finance AI company Hebbia held, in a claude.com article dated July 13, 2026, that breaking work into steps remains important "no matter how brilliant the model is." Its approach replaces one long model run with smaller steps that are repeatable and checked. The tool Hebbia was adopting to compose jobs this way was the Claude Agent SDK.